# Decision Guide: Controlling Who May Use an MCP Handle

An MCP (Model Context Protocol) server can return a handle, an ID for a record such as an event or an order, which Claude passes back in later tool calls. A hosted server has to check who may use each handle. The method depends on whether people sign in.

**Do people sign in to the MCP server with their own accounts?**

*If yes,* keep an access list for each handle.

- Decide who belongs on it. That might be only the person who created the record, or everyone on a team.
- Save the list with the handle, and refuse any request from a person who isn't on it.
- Identify the sender through the `subject` field of the OAuth access token that comes with the request. The developer has to set this field. Until it is set, `subject` is `None` for everyone, so the server can't tell people apart by reading it.

*If no,* the handle itself grants access, because anyone who has it can use it.

- Generate handles that are hard to guess, as Python's `uuid.uuid4()` does.
- Set a time limit on them.

**Does OAuth sign-in make handles unnecessary?**

It does not when a person can have several records. OAuth tells the server which person is using Claude, but not which of that person's records the request is about. A staff member may be planning two events, and a print shop customer may have several unfinished orders. In those cases the `subject` field answers who is asking, and the handle answers which event or order is meant. A server with sign-in uses both: it finds the record by its handle and checks the person against that handle's list.